Athena Intelligence automated compensation memos at an AmLaw 100 firm, described in Anthropic's case study as a top-tier law firm. Claude generates and distributes all 400 monthly memos end-to-end, running overnight with zero manual intervention. Before that, the job took 2–3 days every month. It involved Excel macros, individual PDFs and manual drops into secure SharePoint folders with a two-person verification check.